Telling the Anthropic account team, or Anthropic support, which access programs a company's Claude organizations use is worth doing when Enterprise Frontier Safeguards (EFS, beta) is the goal, because some programs are incompatible with it. One program is expressly allowed alongside EFS, with a caveat: its requests get no benefit from the data retention exemption, the vendor-link approval that runs models requiring data retention under the vendor's Legacy zero data retention. That program is the Cyber Verification Program.